Arjun maintains an internal script that hands out AWS keys as plain lines of text. He wants Claude Code on Amazon Bedrock to read credentials from it and needs to know what shape to print.

The `awsCredentialExport` setting in the Claude Code settings file names a command that prints credentials, and that command must output JSON in this format:

```json
{
  "Credentials": {
    "AccessKeyId": "value",
    "SecretAccessKey": "value",
    "SessionToken": "value",
    "Expiration": "2026-01-01T00:00:00Z"
  }
}
```

Arjun changes his script to emit this object with the real values filled in. A second shape works too. Claude Code accepts the flat output of `aws configure export-credentials --format process`, which carries the same keys at the top level with no `Credentials` wrapper around them. A colleague who relies on that AWS CLI command does not have to reshape its output. In the printed JSON, `Expiration` is optional.